An engineer's own entries are normally added to a centrally defined list in Claude Code, which can widen permission rules, network domains, readable paths, and the MCP server list. Extra keys close that gap:

```json
{
  "allowManagedPermissionRulesOnly": true,
  "sandbox": {
    "network": { "allowManagedDomainsOnly": true },
    "filesystem": { "allowManagedReadPathsOnly": true }
  },
  "allowManagedMcpServersOnly": true
}
```

These keys go in managed settings, which a platform team delivers by mobile device management (MDM) or the admin console. Values placed there take precedence over personal settings files, project files, and `--settings` values, subject to limits in the delivery method.